A sales dashboard assistant on Opus 5.5 has a tool that draws charts. The tool replies with a short "done", and the app then posts the chart image as a separate user message. Over a long session the charts accumulate, and the developer wants old ones to fall away without disturbing the model's reasoning.

Where the image sits decides whether that is possible. The Claude API has no server-side way to prune an image in a plain user turn, and removing it on the client is an edit under preserved thinking, the Opus 5.5 check that binds `thinking` blocks to earlier messages. The app should return a generated or fetched image inside the `tool_result` of the tool that produced it. Server-side context editing can then clear old tool results with no client edit.

This is the second choice for images. Downscaling at ingestion so that every image can stay ranks above it.